A connection to paperswithcode.co and a set of MCP tools for research on AI/ML papers are the two things bundled in one Claude marketplace plugin. The connection comes from the component named Paperswithcode, while the tools come from the component named pwc-mcp. Together, these two parts are what the marketplace listing shows as included in the Papers with Code plugin.